**Q: My Claude API agent already uses automatic caching. Of all the extra cost tricks, which one actually saved money when somebody measured it?**

In the Claude Cookbook guide "Cost Optimization on the Claude API" (published August 9, 2026), the winner was one explicit `cache_control` breakpoint on the system block. The test agent adjudicated insurance-style claims on Sonnet at medium effort with automatic caching. Adding the breakpoint cut cost per task from about $0.050 to about $0.022, and both trials still passed 10/10. Among the levers added to that interactive loop, no other one moved the cost-quality frontier at the 10/10 bar. In Python, the system parameter looks like this:

```python
system=[{
    "type": "text",
    "text": SYSTEM_PROMPT,
    "cache_control": {"type": "ephemeral"},
}]
```